A developer building a form for her IT team wants staff to paste in an identifier and test one of the company's encryption keys. She has to decide how many inputs the form needs, what type each holds and how long a value may be.

For the Claude API's Validate External Key endpoint, in the beta organization API, one input is enough. The endpoint takes a single path parameter, `external_key_id`, a string holding the ID of the External Key, with a maximum length of 2048. She can make it a text field, reject anything longer than 2048, and place the value in the URL:

```
POST /v1/organizations/external_keys/{external_key_id}/validate
```

That ID tells Anthropic which external key config to test against the customer's KMS (key management service) with an encrypt/decrypt roundtrip.